# Postmortem: A Resumed Sub-Agent Lost Its Reasoning

**Background.** Our orchestrator calls the Claude API and replays each sub-agent's transcript when the sub-agent resumes. We depend on preserved thinking: a `thinking` block carries a `signature` that records the conversation before it and the previous thinking block, and the API verifies those on replay. Resumed sub-agents began failing that verification. We found three defects.

**Defect 1: system messages were not stored.** The transcript table kept only user and assistant turns, so mid-conversation `role: "system"` messages vanished on resume. The diagnosis header named the pattern `system_blocks_stripped`. Our first patch regenerated those messages from a template, which changed their text in place and is the sibling break, `system_block_rerendered`. They are now saved with the transcript and replayed verbatim.

**Defect 2: a gap in the thinking chain.** With the rest of the prefix intact, the header read `kind=predecessor_missing; pattern=not_applicable`. Our serializer skipped `thinking` blocks whose text was empty, which removed blocks from the middle of the sequence. Keeping such a block while omitting its empty `thinking` field is no repair, since that request gets a 400. We also audited the other usual culprits: filters on `type == "thinking"`, serializers that discard unknown block types, a hand-rolled stream parser that loses the `signature_delta`, and strip-and-retry logic that leaves no record.

**Defect 3: shortened thinking text.** A column limit truncated long thinking text, and the API answered with `thinking_modified`, a separate 400 saying the block "cannot be modified". Summarizing or re-wrapping the text triggers the same error.

**Actions.** Thinking blocks are stored and resent byte for byte. Replayed blocks keep their order (a shuffle reports `predecessor_reordered`) and form a contiguous window of the original, trimmed only from the front or the back. Any forced strip is deterministic and recorded, so every later request repeats it identically.